# Troubleshooting entry: `commands path not found: <path>` in Claude Code

**Symptom.** The **Errors** tab of the `/plugin` panel shows `commands path not found: <absolute path>`, with the guidance `Check that the path in your manifest or marketplace config is correct`. The same message appears for `skills`, `agents` and `hooks`.

**Cause.** Claude Code took a path from the plugin's manifest (`plugin.json`) or from its marketplace entry, resolved it against the plugin root, and found nothing at that location.

**Fix.**

1. Read the path in the message. It is the absolute path that Claude Code checked.
2. Compare it with what is on disk.
3. Correct the path or create the directory.
4. Run `/reload-plugins` in the session.

**Rules for a corrected path.** Manifest paths are relative to the plugin root and begin with `./`, as in `./commands`. Pointing outside the plugin doesn't solve the problem. A path that resolves beyond the plugin root is dropped and produces a different message, `<component> path escapes plugin directory`.

**Exception for synced plugins on older versions.** Look at the row's label. Before v2.1.299, this message could show up at startup on a row tagged like `synced[0]`, which marks a plugin synced from claude.ai. It appeared when another Claude Code session on the machine had updated that plugin moments before and moved its files. In that case, restart Claude Code to load the plugin. Update to v2.1.299 or later so that the message no longer appears for this reason.